# Pull request description: run the nightly cURL script with a Developer API key

**Why.** The script calls the Claude API using CLI sign-in credentials, which belong to whoever ran it by hand. It is moving to an unattended server, where it will use a service account key, a type of Developer API key that acts as a service account. The key is scoped to the organization.

**Change 1: the credential.** Only the value after `Bearer` differs.

```diff
- Authorization: Bearer $(ant auth print-credentials --access-token)
+ Authorization: Bearer $ANTHROPIC_API_KEY
```

This is the same edit that any CLI sign-in cURL sample in the Claude Platform docs needs. SDK samples, CLI samples and cURL samples that send `x-api-key` read `ANTHROPIC_API_KEY` already.

**Not added: `x-api-key`.** That legacy header could carry the key in place of `Authorization`, but a request sends just one of them, so the script keeps `Authorization` alone.

**Change 2: the workspace.** An organization-scoped key works in several workspaces, so each Claude API request has to say which one it uses:

```diff
+ anthropic-workspace-id: wrkspc_01AbCdEfGhJkLmNpQrStUvWx
```

With the line missing, the API returns a 400 `invalid_request_error` whose message says to add the header or use an API key that is scoped to a workspace.

**Note for reviewers.** The header is attached to the Claude API calls individually and not to a shared request helper. Admin API requests, which manage the organization, refuse `anthropic-workspace-id`, and they go through the same helper.

**Where the ID came from.** It was copied from the ID column at `platform.claude.com/settings/workspaces`, a Claude Console page that lists the default workspace as well. List Workspaces in the Admin API is the other route, and it omits the default workspace unless `include_default=true` is passed.